A scheduling puzzle or a tricky bug often needs to be worked out before anything useful can be said about it. The Claude API lets Claude do that working-out first, reasoning through the problem and then giving its answer. The developer decides how much of the reasoning to look at. This pre-answer work, and the feature that provides it, is named thinking.